**Two messages per bucket incident**

Sealed Safety Data might be lost if it can't get into your customer-owned storage bucket, so your Anthropic account team needs one immediate report for every failure. A second report, sent once the bucket works, allows the team to confirm whether Anthropic must recover data from the failure period. The trigger for both is a field in the Claude Admin API's bucket response (header `anthropic-beta: efs-2026-10-01`): the first message goes out when `status.healthy` is `false`, the second when it is `true` again.